**How to switch the agentic search harness to BrowseComp**

This procedure applies to the Claude Cookbook's Python harness for reproducing agentic search scores on the Messages API, once it already runs DeepSearchQA.

**1. Note how the answers differ.** A DeepSearchQA answer can be a set of items, so it is scored with F1. A BrowseComp question, such as "Which 1995 film…", has a single answer.

**2. Leave the agent alone.** The tools, the betas and the `sample()` loop that runs the search agent on one question all stay as they are. The grader is the only harness change.

**3. Swap in the single-letter judge.** In the code below, `result` is the dictionary that `sample()` returned for the first demo question.

```python
from utils.agentic_search import grade_browsecomp

GRADER_MODEL = "claude-opus-4-6"

bc_grade = grade_browsecomp(client, GRADER_MODEL, SAMPLE_QUESTIONS[0], result["text"])
print(bc_grade)
```

The judge model replies with one letter: A for correct, B for incorrect and C for abstain. The returned dictionary holds `example_id`, `extracted_answer`, `grader_letter` and `accuracy`. For the demo question answered by `claude-sonnet-5-5`, `grader_letter` was `'A'` and `accuracy` was `1.0`.

**4. Aggregate.** Accuracy for the whole run is the fraction of questions that received an "A" verdict.

**5. Decide how strict the reproduction must be.** The harness's own configuration values are a good default. To match the published BrowseComp number strictly, use the exact effort tier (the `effort` level) and compaction trigger at which the score was reported. Both are in the model card of the model being tested. Each Claude model has its own card, which lists the published agentic-search scores and records the configuration behind every published benchmark number.